Farid wants to contribute to the Model Context Protocol (MCP) and has ideas on agent authentication, tool results and SDK tooling. He doesn't know whom to approach for each.

Every priority area in the MCP roadmap of 2026-11-16 names the Core Maintainers responsible for it:

- Agent Identity and Enterprise-Ready Security: Paul Carleton and Den Delimarsky
- Improved Primitives: Kurtis Van Gent, Peter Alexander and Den Delimarsky
- Improved SDK Developer Experience: Den Delimarsky and David Soria Parra

Den Delimarsky appears in all three of these areas. Anyone interested in contributing can reach these maintainers on Discord. Farid's authentication idea belongs to the first area, his tool-result idea to the second and his SDK idea to the third. If he writes a Specification Enhancement Proposal (SEP), he should first raise it with the relevant Working Group.